**Q: I figured archiving a shared Claude project kicks everybody out, so I archived ours to clear the member list. Did that work?**

It didn't. Archiving a shared project leaves its sharing permissions alone and removes no one. Claude keeps all members, their permission levels and the project knowledge, and unarchiving restores everything exactly as it was.

To revoke someone's access, remove that person in the project's sharing settings. You can do that either before or after archiving, so it isn't too late: a member with "Can edit" permission opens the "Share" menu, clicks the role next to the name and selects "Remove access." This applies to classic projects on Team and Enterprise plans.